**`ClaudeOrchestratorQueueWaitHigh`**

`ClaudeOrchestratorQueueWaitHigh` is a `warning`-severity Prometheus alert for Claude Code self-hosted environments (public beta on Team and Enterprise plans). It fires when over 1% of queue waits in the last 10 minutes exceeded 160 seconds and that condition holds for 5 minutes. The rule is only for on-demand runners, which the orchestrator starts as sessions queue, and needs no edit for the namespace.

```yaml
- alert: ClaudeOrchestratorQueueWaitHigh
  expr: |
    histogram_quantile(0.99, sum by (namespace, le) (
      rate(claude_code_self_hosted_orchestrator_session_queue_wait_seconds_bucket[10m])
    )) > 160
  for: 5m
  labels: {severity: warning}
```